A member of a law school's ethics office is asked whether the clinic has to tell clients that AI helped with their case, and which authorities to read first.

The README of Claude for Law School Clinics, a plugin from Anthropic's anthropics/claude-for-legal repository, leaves the decision to the clinic and names the references. It tells clinics to confirm their client consent and disclosure practices for AI-assisted work per ABA Formal Opinion 512 (2024), the state bar's AI guidance if any exists, and Model Rules 1.1, 1.4, 1.6 and 5.3.

Two steps follow: decide whether and how the clinic discloses AI use to clients, and document it. This must happen before the plugin is used on real client matters, and `/legal-clinic:cold-start-interview` records the decision in Part 0.